**I thought MCP groups lived on forever unless moderators shut them down. Can a Working Group end any other way?**

What you're remembering is the rule for Interest Groups, the discussion-oriented type, which are retired only when moderators or core+ maintainers decide that expectations aren't being met. Working Groups have more exits. SEP-1302 (created 2025-08-05, Final, preserved as a historical record of Model Context Protocol governance) retires a Working Group in any of these cases:

- Community moderators or core+ maintainers decide it isn't meeting expectations.
- It has gone at least a month without a work-in-progress Issue or PR.
- It has completed all the Issues/PRs it intends to pursue.

So a Working Group that finishes everything it planned is retired as well.